In Anthropic's Bio-Research plugin, the instrument-data-to-allotrope skill names five UV-Vis spectrophotometry instruments that have native allotropy parsers, each with a Vendor enum value and file types. Thermo Fisher NanoDrop One uses `THERMO_FISHER_NANODROP_ONE` with .csv or .xlsx, NanoDrop Eight uses `THERMO_FISHER_NANODROP_EIGHT` with .tsv or .txt, and NanoDrop 8000 uses `THERMO_FISHER_NANODROP_8000` with .csv. Unchained Labs Lunatic is `UNCHAINED_LABS_LUNATIC` (.csv, .xlsx), and Thermo Fisher Genesys 30 is `THERMO_FISHER_GENESYS30` (.csv).